A newly created organization might not have Legacy ZDR (zero data retention), which is why you work out its setup with your Anthropic account team ahead of creating it. You would normally keep your own Claude usage in a third workspace, account, project, or subscription, apart from eligible and ineligible customer traffic. Placing it in its own organization instead, so that the traffic needs only one move, is the approach for companies that plan to adopt Enterprise Frontier Safeguards.